**Short webhook TTLs in MCP Events servers**

Short granted TTLs let a Model Context Protocol (MCP) server hold webhook subscriptions in memory, with no external storage, according to the non-normative SDK guidance of SEP-3415 (Events Extension, 2026-10-05). The cost appears at restart, when all webhook subscriptions are lost. Clients resubscribe on their next refresh cycle and pass the last cursor they persisted. An event type backed by a durable upstream then resumes without gaps. An emit-only event type, which has no check function to query past changes, loses whatever occurred during the outage.